All or none is the rule for cited documents within one Claude API request. You can't ask Claude for passage references from a handbook while attaching a second document that has references switched off, because mixing the two states is not allowed. To get references, repeat the setting on every document block, as in this Python fragment:

```python
documents = [
    {
        "type": "document",
        "source": {"type": "text", "media_type": "text/plain", "data": text},
        "citations": {"enabled": True},
    }
    for text in ["The grass is green.", "The sky is blue."]
]
```

That repeated setting is `citations.enabled=true`, the per-document switch for the citations feature.